A legal team's time should go to the calls that actually need a lawyer, and that is the aim behind how Anthropic positions one of its products in legal work. The first-pass review is the step that gets handed off, while the lawyers keep those calls. The product that takes on this first pass is Claude Cowork, according to the page for Anthropic's on-demand webinar "Claude for Legal teams".